An automated dependency bot opened a pull request in Lena's repository, a TypeScript app that drafts replies for a travel agency's support desk. It proposed moving Anthropic's google-cloud-sdk package from 0.2.0 to 1.0.0. She usually merges such updates unread, and the two releases were only a day apart, so this one looked harmless.

This update deserves a review. Version 1.0.0 of the google-cloud-sdk package in Anthropic's TypeScript SDK, released on 2026-10-21, added support for the new API version 2026-10-21. The changelog listed that item as a feature and also marked it as a breaking change. The API version carries the same date as the release, which makes the pair easy to remember.

For Lena, the practical step is to test her app against 1.0.0 before merging. Version 1.0.0 is also the release to move to if she needs support for API version 2026-10-21.